The Funnel plugin for Claude, which provides cross-channel marketing analytics, lists 24 tools on its claude.com marketplace page. Of these, 13 have names that start with the prefix `measurement_`, for example `measurement_get_performance_report` and `measurement_create_media_plan`. The remaining 11 carry no such prefix and include `list_workspaces`, `query_data` and `search_fields`.